**Decision guide: choosing a resolution type in `/matter-close`**

The matter-close skill in the litigation-legal plugin of Anthropic's claude-for-legal repository applies when a user wants to close a litigation matter, remarks that it "is done", or has a settlement, dismissal, judgment, withdrawal or consolidation to record. The first thing it captures is the resolution type, one of seven values, each with its own supporting details.

| How the matter ended | Value | Details to capture |
|---|---|---|
| The parties settled | `settled` | Counterparty, dollar amount, structural terms |
| It was dismissed | `dismissed` | With or without prejudice, and by what mechanism |
| Judgment went for the company | `judgment-for-us` | Stage reached, appeal exposure |
| Judgment went against the company | `judgment-against-us` | Stage reached, appeal status, exposure crystallized |
| The counterparty withdrew | `withdrawn` | The circumstances |
| It merged into another matter | `consolidated` | The slug (identifier) of the parent matter |
| None of these fits | `other` | An explanation |

The two judgment values differ in what they ask about appeals. A judgment for the company calls for the appeal exposure, while a judgment against it calls for the appeal status and the exposure that has crystallized.

**Which date to use.** The skill wants the date on which the matter actually ended. For a settlement that is the day it was executed, for an order the day it issued, and for a dismissal the day it was filed.

**Whether to attach a document.** The skill also prompts for the file path of a related document, such as the settlement agreement, final order or dismissal. Supplying it is optional, so a matter can be closed when no path is available.